An operations lead at a logistics firm wants to package her team's working habits for Claude, but she cannot tell how many pieces such a package needs. Anthropic's knowledge-work-plugins repository on GitHub has worked examples for that decision. In the cowork-plugin-management plugin, the create-cowork-plugin skill includes the file `references/example-plugins.md`, which gives three complete plugin structures at different complexity levels. They are meant as templates for Phase 4 of the skill, the implementation step.

The minimal example, `meeting-notes`, has a single skill. The standard example, `code-quality`, combines skills with MCP, which provides the integration with an external service. The full-featured example, `engineering-workflow`, uses skills, agents, hooks and MCP. She can compare her needs with the three levels and start from the closest one. If her team has one repeated task and no outside service to connect, the minimal template fits.